**Our greenhouse controller has a `temperature` variable. Does the SDK upgrade affect it?**

*The same repo calls Claude through the `anthropic` Python SDK. My 0.x to 1.x search flagged the sensor code, a `urllib.parse` import and some pydantic models. Rename them to be safe?*

Leave all of them alone. The upgrade searches match names, and a matching name can be an unrelated use that needs no edit. A `temperature` variable for a thermostat or sensor stays as it is, because only values that feed Anthropic SDK calls count as the removed sampling parameter. `urllib.parse` and a pydantic `.parse_obj` have nothing to do with `messages.parse(stream=...)`, the call that the parse search is after. Likewise, `httpx` calls to other services stay unchanged. Classify each hit before editing, and mark these as unrelated.